**`--lock-to-account`**

`--lock-to-account` is a flag of the Claude Code self-hosted runner, part of the self-hosted environments public beta on Team and Enterprise plans. It bounds which account's sessions a given host executes. It doesn't narrow who can dispatch into the environment: any member of the Anthropic organization can still send sessions there, since dispatch has no per-environment access control.